**ID prefixes `acen_`, `acco_` and `user_`**

`acen_`, `acco_` and `user_` are the ID prefixes in a List Academy Enrollments response from the Claude API. `acen_` marks an enrollment's `id`, as in `acen_01HXYZABCDEFGH`. `acco_` marks a Claude Academy course in `course_id`, as in `acco_tk9do23ky8ac`. `user_` marks the member in `actor.user_id`. The endpoint, `GET /v1/organizations/academy/enrollments`, accepts an Admin API key with the `read:academy` scope and is available to Claude Enterprise organizations only. Claude Platform (Claude Console) organizations and those with HIPAA readiness enabled are excluded.